Claude's voice mode (beta, all plans) can use web search and the user's connected tools during a spoken conversation. Examples of such tools are Gmail, Google Calendar, Google Docs, and Slack. They work as they do in text chat and follow the rules of the user's plan: the Free plan allows one connected tool, and paid plans allow more. Not every result can be shown on screen in voice mode, and using several tools at once can add a short delay.